**Naming a Claude model in a `tau2 run` command**

To select a Claude model in τ²-bench, write its name with an `anthropic/` prefix, following the pattern `anthropic/claude-<id>`. One example is `anthropic/claude-haiku-4-5`, which `TAU_BENCH_SETUP.md` in Anthropic's "Picking the Right Model" workshop passes to the `--agent-llm` and `--user-llm` flags of `tau2 run`. The prefixed format comes from the layer that the benchmark sends model calls through, which is LiteLLM.